**Q: I'm on Windows with a Cardputer-Adv. I've read about a CH9102 driver, but I think that's only for older M5Stack boards. Can I skip it?**

You can skip it. According to the m5-onboard skill in Anthropic's cwc-makers plugin, native-USB ESP32-S3 boards (Cardputer, Cardputer-Adv and CoreS3) enumerate as composite USB-CDC devices using Windows' in-box drivers, and they need no extra install.

The CH9102 USB-UART driver is needed only for boards that connect through a UART bridge chip: Basic, Fire, Core2 and StickC. For those boards the driver is still a manual install on Windows, because WCH doesn't publish a winget manifest for it.